"IF the question is about experiment lift… DO NOT use for raw event counts" is an explicit routing trigger, and "exclude known free-email domains, but keep custom ones like anthropic.com" spells out the mechanics of a gotcha. Anthropic's data team puts lines like these alongside each table's grain, scope and exclusions, while avoiding prescriptive recipes that go stale. The intended reader is an LLM retrieving the text. These files are the analytics reference docs described in "How Anthropic enables self-service data analytics with Claude" (June 3, 2026).